**Trusted Root Certification Authorities store (Windows, Claude Desktop on 3P)**

The computer's (Local Machine) **Trusted Root Certification Authorities** store is where Claude Desktop on 3P (third-party inference) needs the root certificate of a TLS-intercepting proxy's authority on Windows. Install the certificate there, and not in a user's own store. After the install, exit Claude from the system tray and open it again.